An operations team notices that its production agent is running different Skill instructions than yesterday, although nobody touched the application code. One possible cause is that the Claude API requests never specified which version of the Agent Skill to use, so they resolved to the latest one, and a workspace member uploaded a new version that took effect immediately. The fix is to supply the `version` field with a specific version. Production deployments of Agent Skills should be pinned in this way.